**Which Windmill HR feature fits the question? A decision guide for managers**

Windmill HR connects Claude to Windmill, a performance review platform. A manager's questions tend to fall on different time scales, and the connector has a feature for each of the three covered below.

**If the question is about last week, use AI recaps.** An AI recap is a weekly summary of one employee's work, generated by AI and surfaced automatically from connected work tools. The connector can pull these summaries for each employee. "What did Marcus ship last week?" is a prompt that the Windmill HR listing suggests.

**If the question is about the next conversation, use 1:1s.** For one-on-one meetings, the connector can check which meetings are upcoming, prepare a shared agenda, update that agenda, and create a recurring 1:1.

**If the question is about a review cycle's progress, use performance reviews.** The connector tracks cycles and distinguishes the people who have finished from those who still need a nudge. The suggested prompt here is "Who hasn't finished their reviews in the Q3 cycle?"

**If the task is writing the review itself, the features combine.** During drafting, the connector can pull full context, which consists of feedback, AI recaps and 1:1 notes. The weekly summaries and the meeting notes therefore serve a second purpose as material for the review.

Whichever path is chosen, the listing says that access respects the user's Windmill role and permissions.